**Do all the SDKs clean a fallback turn the same way? Reviewing TypeScript and C# code side by side.**

They differ. Both versions of the client-side refusal fallback middleware (beta) strip `fallback` blocks, which mark model handovers, from history. What else leaves that turn depends on the language.

C#, Go, and Java also remove these blocks when they come before the turn's last `fallback` block: thinking blocks, `connector_text`, every `tool_use`, and each `server_tool_use` that has no result.

Python, TypeScript, and Ruby remove nothing extra. After a fallback partway through a stream, your code has to leave those blocks out.

For your review, the C# service using `BetaRefusalFallbackHandler` gets the cleanup automatically, while the TypeScript service using `betaRefusalFallbackMiddleware()` needs its own filter. PHP is a third case, removing only unanswered `tool_use` blocks on streaming requests.